Suppose a team plans to launch more Claude Managed Agents sessions next month with the agent and environment it uses today. Both resources have to remain available for reference, because one housekeeping action removes them from use by new sessions and cannot be reversed afterward. That action is archiving: once an agent or environment is archived, the change is permanent and newly created sessions cannot refer to it.